The effect of a `system.message` can come early in a Claude Managed Agents session with async tools (beta, header `managed-agents-2026-04-01`). When a client sends one along with a tool call's result, it can take effect before the agent reads the output of the script. The client therefore can't count on the agent having seen that output at the moment the message applies.